Running Claude Code cloud sessions on infrastructure your organization operates starts with an environment on claude.ai that runner processes can register with. In the manual setup you make one with two buttons and a name: **New**, found under the **Self-hosted environments** heading, then a name of your choice, then **Create**. These controls sit on the **Cloud environments** admin page (claude.ai/admin-settings/cloud-environments). The feature is a public beta for Team and Enterprise plans, and an Owner must enable **Allow self-hosted environments** before **New** shows up.